Teams that want to reach Customer 360 data and Salesforce capabilities from inside a chat, without switching away from it, are the audience of one Beta plugin in the Claude marketplace on claude.com. Its listing describes that access as secure and says Salesforce security, permissions and governance are honored throughout. The plugin is Salesforce Headless 360, shown as "Salesforce - Beta", and the component doing the work is the Salesforce MCP Server.